Five days ago, a report of possible misuse arrived for one client of a chemistry lab-notebook assistant. The team has finished looking into it, and a developer is now hunting for an endpoint that accepts their answer.

The report is a Safety Case from Enterprise Frontier Safeguards (EFS), a beta feature (Preview on Google Cloud) for which retained data is stored in the platform's own bucket. On Claude Models on Google Cloud (Google managed), the Safety Cases API isn't available, so the answer is a file. After investigating the case, the platform saves a response file in the same bucket that holds the case:

```
gs://YOUR_BUCKET/review-responses/CASE_ID.json
```

`CASE_ID` is the value of the Safety Case's `id`. A response is due within 7 calendar days, or Anthropic may take action, which leaves this team two days, weekend days included.